For `anthropic_beta_bedrock_memory`, the Anthropic Terraform provider's resource for a text document in a memory store, `content` is `null` when the response uses `view=basic`. Two read-only attributes are always set regardless of `view`: `content_size_bytes`, the size of the content in UTF-8 bytes, and `content_sha256`, the content's SHA-256 digest. Together they let you detect changes without fetching the content.